An events-ticketing team runs its internal tool servers on Kubernetes and would rather not handle tunnel credentials by hand when Claude starts using those tools in production.

MCP tunnels on Claude Platform (research preview) connect Claude to private MCP servers, and two production paths exist:

- **Deploy with Helm** is the Kubernetes deployment, with automatic credential management. It fits this team.
- **Deploy with Docker Compose** is a hardened single-host deployment that works with or without programmatic access. It fits a team with one machine instead of a cluster.

The quickstart also uses Docker Compose, but it is a different setup: credentials are provisioned manually, with **Set up programmatic access** left off, and it is the shortest path for local testing. The team can try a tunnel that way on a laptop, then use Helm for the live deployment.